**Does the doc-coauthoring skill have Claude brainstorm a fixed ten ideas for each section?**

No, the count varies. In the Brainstorming step of Anthropic's doc-coauthoring skill (in the anthropics/skills GitHub repository), Claude is told to generate 5-20 numbered options for things a section might include, with the number depending on the section's complexity. While building the list, Claude is to look for two kinds of material: context the user shared that might have been forgotten, and angles or considerations not yet mentioned. At the end of the list, Claude offers to brainstorm more if the user wants additional options. The Curation step comes next, where the user can refer to the options by number.